https://github.com/anthropics/anthropic-sdk-rust is the address of the Anthropic Rust SDK's repository on GitHub. The SDK is the `anthropic` crate, a beta library that gives Rust applications async, typed access to the Claude API. Opening an issue at https://github.com/anthropics/anthropic-sdk-rust/issues serves three purposes: asking a question, reporting a bug and making a suggestion.